**Messages lost between a Linux program and a browser**

At an events company, an engineer named Hana runs a Linux program on the native Zoom Video SDK that sends custom messages to attendees who join the same session from a browser. The messages it sends do not show up on the Web side, and she wants to know why and what to do.

These messages travel over the command channel, which carries custom data between participants within one session. Its reliability is best effort, with no guarantee of delivery. The Video SDK Web command channel guide in the Zoom plugin attributes cross-SDK messages that fail to arrive to a version mismatch or timing issues between different SDK platforms.

The guide's recommended fix is to add a server-side polling fallback, in which the client asks a server for the data at regular intervals. Its example fetches a status endpoint every 3000 ms and stops once the response reports `data.ready`.